**What an issuer mismatch does to an MCP sign-in in Claude Code**

An issuer mismatch, reported as `Issuer mismatch in authorization response (RFC 9207)`, ends an MCP OAuth sign-in in Claude Code before the authorization code is exchanged. The mismatch arises when the `iss` parameter on the authorization server's redirect isn't the issuer Claude Code expected from the server's OAuth metadata. Claude Code fails the sign-in at that point because a wrong issuer at this step is how an authorization server mix-up attack looks.